A developer is adding product-description writing to an online furniture shop, calling Claude through Amazon Bedrock's `bedrock-runtime` endpoint. She knows she wants Claude Opus 5.6 but isn't sure what string goes in the model field.

The string is an inference profile ID, built from three pieces: a prefix, a period, and the base model ID. For Claude Opus 5.6 the base ID is `anthropic.claude-opus-5-6`, so the `global` prefix gives:

```text
global.anthropic.claude-opus-5-6
```

The prefix tells AWS where to route the request through cross-region inference, abbreviated CRIS. The prefixes that Anthropic lists are `global`, `us`, `eu`, `jp` and `au`, and each model takes its own subset. Claude Opus 5.6 is listed with `global` and `us`, so `us.anthropic.claude-opus-5-6` is her other choice. Because this model has a data retention requirement on Bedrock, she should meet that before sending the first request.